Moving a document question-answering app from `claude-opus-4-5-20251101` to `claude-opus-5-6`, or from `claude-haiku-4-5-20251001` to `claude-haiku-5-5`, does not cost you references to supporting passages, since each of those models offers them. The same is true of `claude-sonnet-5-6`, `claude-fable-5-2` and `claude-mythos-5-2`, and of every other active Claude model. The Claude API capability that supplies these references is citations, a stable feature rather than a beta.